Over two years, a podcast producer has piled up reusable post formats and labels, many of them outdated. He wants to clean house through Claude and asks whether it can revise and remove these items or only look at them.

The Buffer plugin in the Claude Marketplace supports organizing content with reusable templates and tags, and it lists five tools for each. The post template tools are:

```
get_post_template
list_post_templates
create_post_template
update_post_template
delete_post_template
```

The tag tools follow the same pattern:

```
get_tag
list_tags
create_tag
update_tag
delete_tag
```

Each set has a get, list, create, update and delete action, so the cleanup he has in mind is covered. After connecting his Buffer account, he can ask Claude to list his templates and tags, update the ones worth keeping, delete the stale ones and create replacements.